`max_wait_seconds` on the async tools wait tool (`wait_20261101`) is passed along to Claude, but the Claude Messages API doesn't enforce it. The property gives the longest that one wait for a slow tool result can last. Since the API keeps no connection open during a wait and measures no timeout, your application is the one that has to apply the limit.

```json
{ "type": "wait_20261101", "name": "wait", "max_wait_seconds": 600 }
```